**Inspecting the token when Zoom Windows SDK authentication fails**

To see whether the JSON Web Token (JWT) looks right while troubleshooting authentication with the Zoom Windows Meeting SDK, print two things: how long the token is and how it begins. The guide in the partner-built Zoom plugin for Claude shows this sample of the expected output, where the preview opens with `eyJ`:

```
JWT length: 358
JWT preview: eyJhbGciOiJIUzI1NiIsInR5cCI...
```

The length comes from `jwt_token.length()`, and the preview of the first 30 characters comes from `jwt_token.substr(0, 30)`.